A developer picking among Claude models can frame the decision as three questions. Which features does the application depend on? How fast must a response arrive? How much can be spent while building the application, and how much once it runs in production? These questions correspond to the key selection criteria on Claude Platform: capabilities, speed, and cost, which are established before a model is chosen.